An IT administrator manages the laptops of a hardware testing group. Server-managed settings have `remoteControlAtStartup` set to `true`, but the testers stay at their benches and don't want sessions automatically linked to their phones.

That linking is Remote Control, which shows Claude Desktop Code sessions on a user's other signed-in devices. With Claude Desktop v4.4212.0 or later, the administrator sets the key to `false` in each computer's highest-ranked MDM policy or managed settings file:

```json
{
  "remoteControlAtStartup": false
}
```

Desktop sessions there then don't connect automatically, even though server-managed settings say `true`. A user-level `HKCU` registry value must not be used for this. Testers can still turn Remote Control on for a session themselves; preventing that requires the admin console.